**Worked Example: Growing a plugin.json Manifest**

A Claude Code plugin defines its metadata and configuration in a manifest at `.claude-plugin/plugin.json`. This example builds one in three stages, using the rules of the plugin-structure skill in Anthropic's plugin-dev plugin.

*Stage one* is the minimum. A manifest containing nothing but `name` satisfies the requirements, provided that the value is lowercase with hyphens (kebab-case), has no spaces or special characters, and is unique across installed plugins. The name `test-runner` fits that format.

*Stage two* adds the recommended metadata:

```json
{
  "name": "test-runner",
  "version": "1.0.0",
  "description": "Brief explanation of plugin purpose",
  "author": {
    "name": "Author Name",
    "email": "author@example.com",
    "url": "https://example.com"
  },
  "homepage": "https://docs.example.com",
  "repository": "https://github.com/user/plugin-name",
  "license": "MIT",
  "keywords": ["testing", "automation", "ci-cd"]
}
```

The `version` value follows semantic versioning, MAJOR.MINOR.PATCH. The `keywords` are used for plugin discovery and categorization.

*Stage three* points to components kept in custom locations. Four fields serve this purpose:

```json
{
  "name": "test-runner",
  "commands": "./custom-commands",
  "agents": ["./agents", "./specialized-agents"],
  "hooks": "./config/hooks.json",
  "mcpServers": "./.mcp.json"
}
```

Each path here begins with `./` and is relative to the plugin root, as the rules demand; absolute paths cannot be used. The `agents` field shows that an array can name several locations. These entries supplement the defaults instead of replacing them. If this plugin also has a `commands/` directory, the commands there load together with those in `./custom-commands`.